# A conversation about scripting webhook setup for Managed Agents

Priya maintains the deployment scripts for a product built on Claude Managed Agents. Tom has just written a receiver for Managed Agents webhooks, the signed POST requests that Anthropic sends when a resource such as a session changes state.

**Priya:** I want the deploy script to create the endpoint. Which API call registers it?

**Tom:** None does. A programmatic endpoint-management API doesn't exist yet. Someone opens the Console, goes to Manage -> Webhooks and registers the endpoint there.

**Priya:** Then I'll write it up as a manual step. Can we point it at the staging server? It listens on port 8443 under an internal hostname.

**Tom:** That fails twice. The URL has to be HTTPS on port 443, and the hostname has to be publicly resolvable.

**Priya:** Once the URL is accepted, does it get every event?

**Tom:** Only the ones we pick. Subscriptions are per `data.type`, the field that names the kind of event. If we leave `vault_credential.refresh_failed` unselected, that type never reaches the endpoint, whatever my handler code expects.

**Priya:** What does my script need from the registration?

**Tom:** The signing secret. It starts with `whsec_`, it is 32 bytes, and it is shown once at creation, so whoever registers the endpoint must store it right then. Your script sets it as `ANTHROPIC_WEBHOOK_SIGNING_KEY`. My Python code verifies deliveries with `client.beta.webhooks.unwrap()`, which reads the secret from that variable.

**Priya:** And when we want to replace the secret later?

**Tom:** Rotation is supported, and it lives on the same Manage -> Webhooks page in the Console where the endpoint was registered.